**Q: We're adding AI agents to our team's projects. What does Asana's experience suggest for keeping their work visible?**

Anthropic's September 29, 2026 article on Asana's human-agent teams recommends three practices. First, bring agents in where your team reviews work, so that the request, the agent's steps and the results sit together and reviewers can change either the instructions or the output. Second, make agent work visibly agent work, so people know that an AI agent is doing it rather than a human colleague. Third, enable reviewers to coach the agent's work. Asana's agents support this by posting their plan and steps in the shared task, where other reviewers can add instructions or feedback.